The roadmap-update skill in Anthropic's product-management plugin singles out dependencies as "the biggest risk to roadmaps" and tells Claude to surface them explicitly. Dependencies here are the things an item waits on, such as infrastructure work from another feature, work from another team, or a vendor, partner or third-party integration.